**Storing the PKCE code_verifier in a Zoom OAuth app**

The `code_verifier` is the random secret that an app generates for PKCE (Proof Key for Code Exchange), an OAuth 2.0 security extension. According to the PKCE guide in the OAuth skill of the Zoom plugin (partner-built/zoom-plugin in Anthropic's knowledge-work-plugins GitHub repository), the verifier must be stored securely until the token exchange. A server-side app keeps it in the session. A mobile app uses secure storage, which means Keychain on iOS and EncryptedSharedPreferences on Android.

```javascript
req.session.pkce_verifier = code_verifier;
```